Developers looking for Anthropic's published material on making a Claude API application respond sooner can open https://platform.claude.com/cookbook/latency-optimization-latency-optimization. In that URL, the words "latency-optimization" appear twice in the final segment, joined by a hyphen. The page at that address is a cookbook, and it carries the title "Latency optimization on the Claude API".